Cache pre-warming is a Claude prompt caching technique that loads a system prompt or tool definitions into the cache before a user triggers a real request. It can reduce the latency penalty that a cache miss adds to the first user interaction. The result is a lower time-to-first-token (TTFT), which is useful for latency-sensitive applications.